**Q: Adding one more subagent: I sent an update with just the new ID in `predefined_agents`, and the others vanished. Bug?**

That's expected, because a `predefined_agents` list you send replaces the stored list. Send every agent you want to keep. For a Claude Managed Agents (beta) update that stays on the `multiagent_20261001` type, the remaining rules are:

- A setting or field you omit keeps its stored value.
- A setting or field sent as `null` returns to its default, along with everything inside it, regardless of what was stored.
- A setting sent with a different `type` replaces the stored setting, and its omitted fields take their defaults.
- Each object you send must include its `type`, and an enabled `advisor` must include its `model`.